Experimental and Beta extensions to the Model Context Protocol (MCP) differ in how freely they may evolve. An Experimental extension can change anything, at any time. A Beta extension should prefer additive changes, for example new optional fields or capability flags in its settings object. Beta still permits breaking changes, but they should be rare and batched, they should be announced in the Working Group or Interest Group first, and they should be recorded in a changelog.